# Design note: why subagents and forks treat Claude Code's prompt cache differently

Prompt caching in Claude Code works by exact match on the start of a request, known as the prefix. Whether delegated work gets a cache hit on its first request depends on whether it begins with content that was already cached.

**Subagents start cold.** A subagent opens a separate conversation with a system prompt and tool set of its own. Its prefix differs from the parent's, so its first request cannot read the parent's cache. Over its turns it warms a cache for itself. If Claude later resumes that subagent, the first request of the resumed run can read what the original run warmed.

**The parent loses nothing.** Seen from the parent conversation, the subagent's call and its result are appended at the end. The parent's prefix is unchanged and its cache is unaffected.

**Subagent caches are short-lived by default.** Claude Code assigns cache lifetime (TTL) by bucket, and subagents are outside the main-conversation bucket. They receive five minutes, even on a Claude subscription where the main conversation gets one hour within plan usage, until you choose a longer TTL.

**Forks start warm.** A fork carries over the parent's system prompt, tools, and conversation history exactly. Since nothing in the prefix differs, its first request reads the parent's cache.

**Copies and compaction preserve the prefix too.** A session copied with `/fork` needs an isolation instruction, and Claude Code delivers it as a message at the end of the copied conversation, which keeps the original conversation's cache intact. The summarization call made during compaction shares a prefix in the same way.